An application may start sessions for weeks with the same request and find that the newer ones use a revised prompt. In Claude Managed Agents (beta) this is expected when the agent config was updated in between and the request names the agent by ID alone. A bare ID passed to `POST /v1/sessions`, such as `agent: "agent_abc123"`, is the string shorthand, and it means the latest version. Holding new sessions on a chosen version calls for `{type: "agent", id, version}` in the `agent` field.